Section 6.1 (Study Intervention(s) Administration) and Section 6.2 (Preparation/Handling/Storage/Accountability) of the NIH/FDA protocol template in Anthropic's Clinical Trial Protocol skill should, with their subsections, clearly differentiate between products when a trial evaluates multiple study interventions. The placebo or control product is addressed within each part of both. If the control is handled differently from the study intervention, the protocol states separately how each is handled, and if it is handled the same way, the protocol says so. Any part that is not relevant to the trial is noted as not applicable.